**Signed in through the CLI, no key in sight**

A developer who has completed a CLI sign-in can call the Claude API from Java without passing anything to `apiKey()` or `authToken()`. The same holds for a workload set up with Workload Identity Federation. The API still demands a credential and responds with error 401 when there is none. In these cases the Anthropic Java SDK can locate the credential on its own when the client is configured with `fromEnv()`.